**Q: What fields come back for each group from `anthropic_beta_rbac_groups`?**

Six read-only attributes come back on every entry in the `items` list of this data source, which belongs to the public beta Anthropic Terraform provider (`anthropics/anthropic`). They are `created_at`, `id`, `name`, `role_ids`, `source_type` and `updated_at`.

Five of them are strings. `id` and `name` identify the RBAC (role-based access control) Group, `source_type` tells you how it was created, and `created_at` and `updated_at` are timestamps of its creation and last update. The exception is `role_ids`, a list of strings holding the IDs of the RBAC Roles attached to the group.